**Automatic versus explicit memory search in Cognee Memory**

On every prompt, the Cognee Memory plugin for Claude Code searches session memory automatically, using hooks that fire at set events. Some searches go further than that, for example a query of the permanent knowledge graph or a search limited to one data category. Those are run explicitly, and the skill provided for them is `cognee-search`.